In v2 of the Claude API Java SDK, you could assemble a request with only a method and get back an object with a `null` base URL. That stops working in the major version for API version `2026-10-21`. Requests that the SDK creates carried a base URL all along, so look at the ones your own code creates, for example in interceptor tests. Give each one a base URL, or the `HttpRequest` builder's `build()` raises `IllegalStateException`.

```java
HttpRequest request = HttpRequest.builder()
    .method(HttpMethod.GET)
    .baseUrl("https://api.anthropic.com")
    .build();
```